**Q: In the email-agent demo, what comes back if I ask for a UI state that was never saved?**

You get null. The UI State and Components Specification for the email-agent demo in anthropics/claude-agent-sdk-demos defines this TypeScript operation for fetching a UI state (persistent application data) by its ID:

```typescript
uiState.get<T>(stateId: string): Promise<T | null>
```

The promise resolves to the typed data when the state exists and to null when it doesn't, so check before using the result. With `FinancialDashboardState` as the interface of the financial dashboard state:

```typescript
const state = await uiState.get<FinancialDashboardState>("financial_dashboard");
if (state === null) {
  // this state doesn't exist
}
```